# Handling rules for Compliance API keys

Both key types that the Compliance API accepts deserve the care given to a production database credential. Primary owners and organization owners issue Compliance Access Keys in claude.ai, and organization admins issue Console Admin API keys in the Claude Console. The Claude product that an organization uses determines which one it creates. Compliance Access Keys, for instance, are limited to organizations that belong to a Claude Enterprise tenant.

**Rule 1: Decide coverage up front.** A Compliance Access Key gets its access at the moment of creation. A new key applies to one organization, and the exception is a key created at admin.claude.com.

**Rule 2: Understand the read scope.** `read:compliance_user_data` exposes every chat, file, project and session transcript across each organization within the key's coverage. That includes material the primary owner has never viewed.

**Rule 3: Understand the delete scope.** `delete:compliance_user_data` lets the holder delete chats, files, projects and code artifacts, and the deletion is permanent.

**Rule 4: Store keys in a secrets manager.** Source control and SIEM forwarder configuration are never acceptable places for them. The rule binds Console Admin API keys just as it binds Compliance Access Keys.

Consider an engineer who connects the Compliance API to a SIEM and pastes a Compliance Access Key into the forwarder's configuration file. That breaks Rule 4, and committing the file to a repository breaks it a second time. If the key carries `read:compliance_user_data`, the string in that file can read all chats and session transcripts in the covered organizations. The key belongs in the secrets manager.